Three Fable, three Mythos, four Opus, two Sonnet and one Haiku model can take a late-arriving system instruction on the Claude API and on Claude Models on Google Cloud (Anthropic managed). They are Claude Fable 5, 5.1 and 5.2; Claude Mythos 5, 5.1 and 5.2; Claude Opus 4.8, 5, 5.5 and 5.6; Claude Sonnet 5.5 and 5.6; and Claude Haiku 5.5. The list holds for the Messages API (`role: "system"` entries) and Managed Agents (`system.message` events) alike. The capability is named mid-conversation system messages.